**The full key resource name for CMEK**

The full resource name of a Google Cloud KMS key is what the person adding the key in Claude needs for customer-managed encryption keys (CMEK). It has this format:

```text
projects/<your-project-id>/locations/<region>/keyRings/<your-keyring-name>/cryptoKeys/<your-key-name>
```

In the Google Cloud console, open the key's **Actions** menu on the key ring details page and click **Copy resource name**. The gcloud CLI prints it with:

```bash
gcloud kms keys describe <your-key-name> \
  --project=<your-project-id> \
  --location=<region> \
  --keyring=<your-keyring-name> \
  --format="value(name)"
```